**Our research agent is pinned to Claude Opus 4.7 and leans on its reasoning after each search result. If we move from Google-managed Google Cloud to Foundry on Azure, does that carry over?**

Claude Opus 4.7 isn't on the Azure-hosted list for that feature, which is called interleaved thinking. The Claude Opus models with Available status on the Messages API are:

| Platform | Claude Opus versions |
| --- | --- |
| Claude Models on Google Cloud (Google managed) | 5.6, 5.5, 5, 4.8, 4.7, 4.6 |
| Microsoft Foundry (hosted on Anthropic) | 5.6, 5.5, 5, 4.8, 4.7, 4.6 |
| Microsoft Foundry (hosted on Azure) | 5.5, 5, 4.8 |

To stay on Claude Opus 4.7 within Foundry, pick the Anthropic-hosted option. To run on Azure hosting with listed support, switch to Claude Opus 5.5, Claude Opus 5 or Claude Opus 4.8.